Getting a workflow-capable agent started takes no special session setup in Claude Managed Agents (beta; workflows aren't supported on Amazon Bedrock). Create an ordinary session with the agent and explain the task. If this particular job should go through a workflow run, meaning a background program that coordinates many agents, say so along with the task; standing guidance can stay in the system prompt, and the decision remains the agent's. Both the task description and the request for a run go in a `user.message`.